**Q: Do I have to hand-write test cases for the evaluator in the "Claude with Amazon Bedrock" course?**

You don't. The Python `PromptEvaluator` class in that Claude Academy course, which wraps the prompt evaluation pipeline, has a `generate_dataset` method that creates test cases for your prompt. You specify three things:

- `task_description`: a description of the task, explaining what your prompt should do.
- `prompt_inputs_spec`: a specification of the inputs your prompt requires.
- `num_cases`: the number of test cases to generate.

With `evaluator` as a `PromptEvaluator` instance, a shortened call looks like this:

```python
dataset = evaluator.generate_dataset(
    task_description="Write a compact, concise 1 day meal plan for a single athlete",
    prompt_inputs_spec={
        "height": "Athlete's height in cm",
        "weight": "Athlete's weight in kg"
    },
    num_cases=3
)
```